A longer cache duration, pre-warming and keep-alives are prompt caching techniques for one narrow Claude API problem: the first request after a quiet spell is slow. Each of the three is billed. They gain nothing for an application with steady traffic, and nothing for a short prefix (the cached opening part of the prompt), so both the traffic pattern and the prefix length should be checked before paying for any of them.